An accountant who sends a monthly bulletin to clients keeps hearing that it looks broken. Younger clients read it in webmail, while several long-standing ones open it in desktop mail software that is two decades old.

Migma, the email marketing plugin for Claude, addresses this range in its marketplace listing. By Migma's account, its email engine draws on insights from more than 100,000 emails, written there as "100,000+ emails", and it renders across both modern and legacy inboxes, "from Gmail to Outlook 2003". Those two names mark the span that Migma claims to cover. For the accountant, the practical step is to create the bulletin in Migma, so that its engine produces the email that both groups of clients receive.